While hunting for seconds in a crossword-clue generator, a freelance engineer spots two tempting targets. The system prompt is long, with a header crediting the puzzle editor who maintains it, and a note says the Claude model is fixed by a contract with a syndication partner. Trimming one or swapping the other might shorten the wait. In latency optimization of a Claude API application, the default is that anything looking owned or pinned is left as it is, and a prompt someone owns and a model pinned by contract are both such cases. The engineer does not halt to ask about them. She treats them as fixed, states that assumption by naming both alongside the first change she proposes, and carries on with other changes. She would ask only if the code made the assumption doubtful.